**What a `user.message` event can carry besides your own words**

The `user.message` event in Claude Managed Agents (beta) is not limited to text that you wrote. If your application relays another person's message through it, outside text reaches the agent by that route. State the origin of any such text when you relay it. Doing so lowers the risk but does not remove it, and the `auto` policy can still treat the relayed words as your instruction, even after you have said where they came from.